**`BetaContainerSkill` and `BetaSkill` in the Anthropic Java SDK**

`BetaContainerSkill` is the beta Messages class for a container skill reference, with the accessors `skillId()`, `type()` and `version()`. It got that name in Anthropic Java SDK 2.59.0 (2026-08-27), having previously been `com.anthropic.models.beta.messages.BetaSkill`. The same release gave the name `BetaSkill` to a different class, the Skill object returned by `create`, `retrieve` and `list`, which replaced `SkillCreateResponse`, `SkillRetrieveResponse` and `SkillListResponse`.

```java
import com.anthropic.models.beta.skills.BetaSkill;  // the Skill object as of 2.59.0
```